A developer on a hospital's scheduling team hears that an organization-wide change is coming and starts copying her local sessions to a spare drive, afraid that her desktop setup will be wiped.

Her Claude Enterprise organization is moving from the Claude Code and Cowork (local mode) HIPAA configuration to the unified HIPAA configuration. On this path, Cowork (local mode), the Code tab in Claude Desktop, code execution, Skills, and Claude in Chrome stay as they were set. The move itself doesn't delete local work, although the cleanup that already runs on members' computers continues.

She won't see new cloud tools right away either. The four newly covered features, which are unified Claude (chat and Cowork combined in one experience), cloud sessions, cloud scheduled tasks, and Remote Control, start off until an Owner turns them on. Other features that are unavailable today stay unavailable.